**Sending teammates to the channel that covers for you**

Colleagues get answers during your absence by tagging `@Claude` in the personal Slack channel where your handoff message is pinned, so it helps to tell them which channel that is. With Claude Tag (Claude in Slack) covering your time away, name that channel wherever you announce that you're out. If you use a Slack status or an out-of-office reply, put the pointer there.